`How should Claude work in channels with guests` is the setting that decides whether Claude Tag (Claude working in Slack) replies in a Slack Connect channel, meaning one shared with another company. The value can be set on the channel or inherited. Claude Tag replies only when it is `Channel only`, which an Owner or a Claude Tag admin of the Claude organization can choose, or `Full access`, which only an Owner can choose, and even then it works with limited access. Wherever a Slack guest is present, Claude Tag is off by default.